`download_id` may appear on at most one entry within a single `browser_state` block of the Claude API's browser use tool (`browser_toolset_20260801`). If a download both starts and finishes during one call, the block therefore lists `download_completed` and leaves out `download_started`. Each download event is reported one time. The `state_changes` array that holds these events is not a running inventory, so transfers still in progress are not listed again on later results.